**Is `anthropic:unknown` a tag value that one of our admins created? Nobody remembers adding it.**

No admin added it. The Usage and Cost Analytics API (beta header `analytics-usage-cost-2026-08-24`) reports chat and session tags under `tags.claude_apps`, and text that starts with `anthropic:unknown` appears there when a member's Claude app sends a value that matches none of the tag's values. Suppose a tag has the values `design` and `support`, and someone's app sends `ops`. The value `ops` matches neither, so the row shows text beginning with `anthropic:unknown`. The app did send something in this case; it just isn't a value defined for that tag.